**Q: I want to start building with Anthropic's Claude API, but I can't work out where the official reference material lives. Where should I look?**

Anthropic publishes its API documentation on the Claude Docs site. The page to open first is the API overview:

https://docs.claude.com/en/api/overview

Note that the domain is docs.claude.com, and the path to the overview page is /en/api/overview. If a teammate asks where the Claude API is documented, that link is the one to send them, since it leads straight to the API part of Claude Docs.